**`font-sans` and `font-mono`**

`font-sans` and `font-mono` are the two font family tokens that an MCP App receives from the host client as CSS custom properties. An MCP App is an interactive interface that appears within Claude's conversational flow. `font-sans` has the value `"Anthropic Sans, sans-serif"`, and `font-mono` has the value `"ui-monospace, monospace"`.

```css
.my-app {
  font-family: var(--font-sans);
}
```